Coming back to earlier work is possible because Anthropic keeps the transcript, while the code lives as a clone of your repository inside a virtual machine isolated for that session. Your account type decides which retention and usage policies cover the code and session data. For prompts, code changes, and outputs, the data policies match those for using Claude Code locally. These are the storage rules for Anthropic-hosted Claude Code cloud sessions.